# Code review: a subagent launcher that stalls a Claude Fable 5.1 lead agent

**Context.** This change adds delegation to a coding agent. Claude Fable 5.1 acts as the lead agent, which owns the task and hands parts of it to subagents. The snippets are pseudocode, and every function name belongs to the application rather than to the Claude API.

**Submitted version**

```text
tool start_subagent(task):
    job = launch(task)
    block until job finishes
    return job.result
```

**Comment 1: the lead is forced to idle.** Because the tool holds its response until the job ends, the lead stops for every subagent it starts. A coding agent on Claude Fable 5.1 should leave the lead free to keep working during that time. Make the launcher return immediately.

**Comment 2: results need a new route.** After that fix, the launcher's response can no longer contain the finished work. Have the harness pass each subagent's output to the lead in a later `user` message once the output is ready.

**Comment 3: add a way to wait.** The lead may reach a step that depends on delegated work. Give it a second tool, distinct from the launcher, that it can call to wait for a result.

**Suggested version**

```text
tool start_subagent(task):
    job = launch(task)
    return "started"          # immediately

tool wait_for_subagent(job):
    wait until job finishes

harness, when a job's result is ready:
    pass the result to the lead in a later user message
```

In the revised design, starting and waiting are two separate actions, and the lead chooses when to take the second one.